Noor added a line to her morning shell script in the hope of keeping her Claude Code plugins fresh. The script runs every day, yet her plugins remain on the same versions. The line is:

```bash
claude plugin marketplace update
```

Run with no marketplace name, this command refreshes the listing of every marketplace, meaning each catalog she installs plugins from. It leaves her installed plugins at their current versions, which explains what she sees.

Updating the plugins themselves takes a different step, and Claude Code has no command that updates all of them at once. Noor can script `claude plugin update <plugin>@<marketplace>` once per plugin. She can also open `/plugin` in a session, select a marketplace on the **Marketplaces** tab, and choose **Update marketplace** to update the plugins she installed from it together.